**The `Session kind` row in `/status` (Claude Code v2.1.221)**

`/status` in Claude Code gained a `Session kind` row in v2.1.221. In a background session, meaning a conversation that keeps running without a terminal and is managed from agent view (`claude agents`, research preview), the row read `background job · attached` when a terminal was attached and `background job · unattended` when none was. Any other session showed `interactive`. Before v2.1.221, `/status` didn't report the session kind.